An event-ticketing company has just created its OAuth app for signing in with Claude (beta). The developer has three loose ends: finding the identifier for his code, adding the brand, and handling the fact that the website and the company's connector send the browser back to different addresses.

All three are handled on the new app's page in the Claude Console. The client ID is displayed there, and it is public, so it needs no hiding. On the **Appearance** tab, he adds the homepage, clicks **Save changes**, and then uploads the logo. The second return address is another redirect URI, the place a browser goes after sign-in. When a product and a connector use different ones, the other is added on the **Settings** tab, followed by **Save changes**.